**Am I right that the Lorikeet plugin for Claude has tools covering integrations, APIs and auth settings?**

Yes. The Lorikeet plugin's listing in the Claude marketplace names eight tools in this area. For tools and integrations, it lists `list_tools`, `list_integrations`, `list_integration_endpoints` and `list_integration_instances`. For APIs, there are `list_apis` and `get_api`. Authentication configurations are covered by `list_auth_configs` and `get_auth_config`. APIs and authentication configurations each have a pair of names, one beginning with `list_` and one with `get_`, while the three integration tools and `list_tools` all begin with `list_`. Lorikeet is a platform whose AI agents, by its own description, serve customers across voice, chat and email.